**Q: When the Claude Security plugin for Claude Code scans a whole repository, I believe it has to tell me about any directory it skipped. Is that so?**

A: It is. In a whole-repository scan, every top-level directory has to be either scanned or explicitly set aside with a reason, such as vendored code, generated code or documentation. That accounting is checked before the search begins and is not taken on trust. The report's Coverage section names whatever was left out and explains why, so a clean result tells you what was examined.